Fine-grained tool streaming removes server-side buffering from the delivery of tool input JSON on Claude Platform. Tool input is the JSON that Claude generates for a tool call, and in a Messages API stream it arrives in `input_json_delta` pieces. With this feature the JSON is streamed without being buffered on the server, and the benefit is lower latency.